**The `"remote_launched"` variant of `AgentOutput`**

`"remote_launched"` is the `status` of an `AgentOutput`, the `Agent` tool's result in the TypeScript Agent SDK, when Claude Code has dispatched the task to a cloud session. In this variant, `sessionUrl` links to that session and `taskId` identifies it. The remaining fields are `description`, `prompt` and `outputFile`, and none of the five is optional.

```typescript
{
  status: "remote_launched";
  taskId: string;
  sessionUrl: string;
  description: string;
  prompt: string;
  outputFile: string;
}
```